A category manager at a beverage company once commissioned a study of sports drinks and got back pages on the wrong countries and the wrong customer group. The error only showed up after all the data had been gathered. Now she is giving a similar market sizing job to Claude and wants to catch such a mistake early.

Claude Cowork offers a checkpoint for this. Cowork, a workspace in Claude, builds a research plan and displays it in the sidebar. The time to review that plan is before it runs, ahead of Claude pulling any data. She checks three things: whether the plan covers the right segments, whether it covers the right geographies, and whether it uses the right frameworks, such as TAM/SAM/SOM if that is what she requested.